**Q: In Warp's issue triage example, what did the improver agent actually change after a maintainer complained about the missing label?**

It made the smallest edit that captured the feedback. Warp's triage agent labels new GitHub issues using an inner skill, a file of domain knowledge, and on one sample issue it missed the "ready to spec" label. The scheduled "update triage" agent, the improver that observes feedback, picked out the concrete signals in the maintainer comments. It then opened a PR editing the inner triage skill so that "ready to spec" is applied when an issue describes a real problem, even though the exact UI or UX shape is not yet defined. That label tells a contributor they can start building product and technical specs against the issue.